To manage an already existing Claude Managed Agents deployment with Terraform, import it by its deployment ID. A deployment binds an agent to what it needs to run autonomously, such as an environment and initial events. The public beta Anthropic Terraform provider supports this import with the following shell command:

```shell
terraform import anthropic_beta_deployment.example_beta_deployment '<deployment_id>'
```

The quoted placeholder is replaced with the deployment's ID. The address before it pairs a sample name, `example_beta_deployment`, with the resource type that receives the deployment, `anthropic_beta_deployment`.